A company that already has an Anthropic organization, even a Claude Enterprise one, ends up with an additional organization after it starts using the Anthropic-run Claude API through a Google Cloud project. The setup steps make a fresh Anthropic organization for the project, which stands apart from the existing one. This is how account setup works for Claude Models on Google Cloud (Anthropic managed).